**Decision guide: which account can connect to the Microsoft 365 plugin for Claude?**

The Microsoft 365 plugin, listed on the Claude marketplace at claude.com/marketplace/plugins/microsoft-365, brings SharePoint, OneDrive, Outlook, and Teams directly into Claude. The type of account that can be connected to it depends on the Claude plan, so two questions settle the matter.

*Question 1: What kind of account is it?* A work or school account has the form you@yourcompany.com. A personal account is one at outlook.com, hotmail.com, or live.com.

*Question 2: Which Claude plan is in use?* On Free, Pro, Max, and Ultra, either kind of account can be connected. On Team and Enterprise, only work or school accounts are supported.

| Claude plan | Work or school account | Personal account |
|---|---|---|
| Free | Yes | Yes |
| Pro | Yes | Yes |
| Max | Yes | Yes |
| Ultra | Yes | Yes |
| Team | Yes | No |
| Enterprise | Yes | No |

A work or school account is thus accepted on all six plans, while a personal account is accepted on four. Someone on the Pro plan with a hotmail.com address can connect it, but someone on the Enterprise plan with a live.com address cannot and would need a work or school account instead.

On access rules, the marketplace listing states that the plugin makes Microsoft 365 a native part of Claude workflows "while respecting all existing permissions and security controls."